**My web service already has OpenTelemetry tracing. What do I have to wire up so the Agent SDK run appears inside my request's trace?**

With beta trace export enabled, you only need to call `query()` while one of your application's OpenTelemetry spans is active. The Claude Agent SDK propagates W3C trace context, the standard way of identifying a parent span across processes, into the Claude Code CLI subprocess automatically. It does so by injecting `TRACEPARENT` and `TRACESTATE` into the child process environment. The CLI reads them and makes its `claude_code.interaction` span a child of your span, so the agent run shows up within your application's trace rather than as a disconnected root. The SDK skips this injection if you set `TRACEPARENT` yourself in `options.env`.